A helper script for an energy-usage dashboard fails inside the agent's sandbox with a missing-file error. The script opens `/data.csv`, which is exactly the path that the developer set when attaching the meter readings:

```python
{"type": "file", "file_id": file.id, "mount_path": "/data.csv"}
```

The mount worked, and the script is looking in the wrong place. Claude Managed Agents (beta, header `managed-agents-2026-04-01`) roots every `mount_path` under the session's uploads directory and not at the top of the filesystem. The Python entry above therefore puts the readings at `/mnt/session/uploads/data.csv`.

The developer leaves the resource entry alone, since mount paths should be absolute and begin with `/`. The script and any instructions to the agent change to use the full location, `/mnt/session/uploads/data.csv`. The copy there is read-only, so cleaned readings go to a new path.